**`memoryStores.update`: the five routes in full**

`memoryStores.update` is an IAM permission in the Admin and User roles of Claude Models on Google Cloud (Anthropic managed). It authorizes these routes:

```
POST   /v1/memory_stores/{memory_store_id}
POST   /v1/memory_stores/{memory_store_id}/memories
POST   /v1/memory_stores/{memory_store_id}/memories/{memory_id}
DELETE /v1/memory_stores/{memory_store_id}/memories/{memory_id}
POST   /v1/memory_stores/{memory_store_id}/memory_versions/{memory_version_id}/redact
```

Only the first edits the store itself. The remaining four create, change or delete a memory, or redact a memory version, so a holder can do considerably more than the word "update" suggests.